With an agent ID written on a sticky note, the on-call developer for a ferry-booking assistant wants to pull up that agent's definition from a terminal. She knows the Anthropic CLI (`ant`) from sending messages, but doesn't know where agents sit among its commands.

Agents are a beta resource, and `ant` groups beta resources under the `beta:` prefix. The group covers agents, sessions, environments, deployments, vaults and memory stores. To fetch one agent by its ID:

```sh
ant beta:agents retrieve --agent-id agent_01...
```

The CLI sends the right `anthropic-beta` header for these commands, so she adds nothing for it. Run at a terminal without `--format`, a retrieve command opens `explore`, the interactive view. Passing a format such as `--format json` prints the agent as text instead.